`until_done()`, `get_final_message()` and `get_final_text()` are methods of `MessageStream`, the object yielded by `client.messages.stream()` in the Anthropic Python SDK. All three block until the stream has been read to completion. Beyond that, `get_final_message()` returns the accumulated `Message` object, and `get_final_text()` returns every `text` content block concatenated together.

```python
async with client.messages.stream(
    max_tokens=1024,
    messages=[{"role": "user", "content": "Say hello there!"}],
    model="claude-sonnet-5-6",
) as stream:
    await stream.until_done()
    message = await stream.get_final_message()
    text = await stream.get_final_text()
```

The methods are awaited here because `client` is an `AsyncAnthropic` client.